**Switching from a parent key to a single-organization key: does logging stop?**

*I was under the impression that only parent-level keys get recorded when they read Security posture through the Compliance API. We're moving one job to a narrower key.*

That impression is wrong, and recording continues after the move. A key for the parent organization and a key for a single organization on Claude Enterprise both cause a Security posture request to record one `compliance_api_accessed` activity. The conditions are identical for the two: the request passes the key, scope and version checks and has no query parameter, and it is recorded whether it succeeds or fails. One field deserves attention in your older activities: `organization_uuid` is `null` for requests made with the parent-organization key.